**I put "never push to main" in CLAUDE.md. That's enough to stop Claude Code from doing it, right?**

Not reliably. A rule in CLAUDE.md depends on Claude reading it and respecting it. Claude will do so most of the time, but "most of the time" falls short for an action as dangerous as pushing to main.

Hard rules, the lines that must never be crossed, belong in a pre-tool-use hook. That hook is code that runs before Claude takes an action and is able to block it. Keep CLAUDE.md for softer conventions, such as where new files go or which export style to use. Before writing any rule, decide which kind it is: guidance goes in CLAUDE.md, and a hard line goes in a hook.